**Decision guide: who in a Claude Enterprise organization should reach a human at Anthropic?**

The Support contacts setting on the Claude Enterprise plan controls which members can reach Anthropic's human support team. It has a toggle, a selection of groups, and a checkbox labeled **Always include Admins and Owners**. Match your goal to a configuration.

**"Specific teams should be able to reach human support."** Turn the feature on and select those teams' groups. Their members are routed to human support, and everyone else gets AI support, which handles most questions instantly.

**"All of our Admins and Owners should have human support too."** With the feature on, check **Always include Admins and Owners**. This extends human support to every Admin and Owner in the organization.

**"Holding an Admin or Owner role shouldn't be what grants access."** Uncheck **Always include Admins and Owners**, which removes that human support access for Admins and Owners.

**"No one should be routed to human support."** Switch the **Support contacts** toggle off. Be sure this is what you intend, because it applies to the whole organization: every user receives AI support only, and nobody is routed to a human.

**"Our members need to know which colleague to ask about Claude."** Support contacts don't address this, since they concern access to Anthropic's team. Use the separate internal help contact setting, which tells members whom inside your organization to contact for help with Claude.